**Distinguishing a tool that adds from one that can erase**

Ingrid's lab keeps an electronic notebook behind a Model Context Protocol (MCP) server. One tool appends observations, and another overwrites old entries. Both write data, but she wants clients to see the difference.

In MCP specification version 2026-07-28, `destructiveHint` in `ToolAnnotations` (the object in a tool's `annotations` field) draws that line. `true` means the tool may perform destructive updates to its environment, and `false` means it performs only additive updates. The default is `true`, so the overwriting tool is already described correctly, while the appending tool needs the value set:

```json
"annotations": {
  "readOnlyHint": false,
  "destructiveHint": false
}
```

`destructiveHint` is meaningful only when `readOnlyHint == false`, that is, when the tool isn't marked as leaving its environment unmodified. It remains an unguaranteed hint, and clients should never base tool use decisions on it when the server is untrusted.